**Q: I'm new to this. If the regulatory-legal setup asks for my policy folder and I don't have the location handy, am I stuck?**

You aren't stuck. In Anthropic's regulatory-legal plugin (claude-for-legal repository), the cold-start-interview skill gives you three options for uploads or path pointers such as a policy folder, an existing watchlist or feed URLs: paste the contents, share a file path, or say "skip for now." If you skip, the gap is flagged in your configuration so you can fill it later.

You also shouldn't be rushed. When a question needs more than a quick tap, the skill tells Claude to say so plainly ("This one needs a typed answer — I'll wait.") and to hold the next question until you respond.